Henrik keeps his git worktrees, the extra working copies of a repository, in a folder beside his main checkout. Whenever Claude Code goes to enter one of them, the terminal asks for his approval, and after a dozen branches in a week he is tired of answering the same question.

The prompt appears because his worktrees are outside `.claude/worktrees/`. Claude Code 2.1.361 (January 6, 2027) added a "don't ask again" option to that terminal prompt. The next time it comes up, Henrik selects "don't ask again" instead of approving just once, and he can leave his worktrees where they are.

The option was added to the terminal prompt for entering a git worktree outside `.claude/worktrees/`. Running `claude --version` shows whether his installation has reached 2.1.361.